Suppose an engineering lead asks how long a service can keep running on the older Fable model before it might be retired. Anthropic's stated floor is June 9, 2027: retirement will not come before that date, and the date is a minimum, not a fixed shutdown day. The model in question is Claude Fable 5 (`claude-fable-5` on the Claude API). It remains available with legacy status, so the lead can schedule a move to Claude Fable 5.2, the current Fable model, with that date in view.